**My brochure is a finished PDF. What does the Flipsnack connector for Claude need in order to turn it into a flipbook?**

It needs a public URL for the PDF. The Flipsnack connector creates a new flipbook collection by importing a PDF from a public URL, so the brochure has to be reachable at such an address when you ask Claude to create the collection. The connector's tool list includes `collection_create`. Like the rest of the connector, this requires admin access to a Flipsnack workspace on a paid plan, and the call is limited to the Flipsnack account you signed in with.